Fantastical is a plugin listed in the Claude marketplace, at claude.com/marketplace/plugins/fantastical. It lets Claude work with the items kept in Fantastical for Mac. The listing describes four kinds of action: reading events and tasks, creating new items, making basic edits, and deleting items. Its description reads in full: "Read events and tasks, create new items, make basic edits, and delete items from Fantastical for Mac." An "Add to Claude" link appears on the listing page.